Trust in the remote machine is the condition that Anthropic attaches to running Claude Code remotely from Claude Desktop. On that machine, Claude Code signs in as the user and also runs its commands as the user, so the feature is intended for trusted machines. This warning applies to SSH sessions, which are started from the Code tab of Claude Desktop.